# Decision Guide: Simple Prompt, RAG, or RAG with Chain-of-Thought for Claude Classification

Three prompt designs were compared in the Claude Cookbook guide "Classification with Claude" (May 19, 2024), which sorts insurance support tickets into 10 categories and tests on 68 tickets. Two sets of numbers exist. One comes from the guide's Python notebook, whose model setting is `claude-haiku-5-5`. The other comes from a run of the Promptfoo evaluation toolkit, recorded on the older `claude-haiku-4-5` at five temperatures.

**Is a simple prompt enough?** It scored about 70% in the notebook, far above the roughly 10% random baseline. On `claude-haiku-4-5` it hovered near 70% whatever the temperature, a sign that the model leaned mainly on the category definitions when it had neither examples nor a reasoning step.

**What does RAG add?** Retrieval-augmented generation inserts similar labeled tickets as few-shot examples, and it lifted notebook accuracy to 94%. In the `claude-haiku-4-5` run it ranged from about 89% to 94%, with 94.12% at T=0.0 and 89.71% at T=0.8.

**What does chain-of-thought add on top?** Having Claude reason before labeling brought the notebook score to 97%. On `claude-haiku-4-5` the combination reached 95.59% at temperatures 0.0, 0.2 and 0.8, and 94.12% at 0.4 and 0.6. The guide read this as a suggestion that written reasoning steadies the output regardless of sampling randomness.

**Which one goes to production?** RAG with chain-of-thought is the recommended choice when accuracy is the goal, backed by the 95.59% recorded on `claude-haiku-4-5`.

**Which temperature should be set?** None. The temperature comparison applies only to the recorded run, because current Claude models do not accept that parameter. Leave sampling at its defaults.